Hosting, retention, privilege protection, single sign-on (SSO), and audit are the subjects that, according to Anthropic, CIOs and IT leaders ask about in connection with deploying Claude for legal work. Answers to their questions on those five subjects appear in Anthropic's deployment guide for the legal industry, which the company put together to help leaders chart a rollout and announced on May 15, 2026.